Imagine that several failing train cases for a Claude-powered app all mention a certain product, and the proposed prompt edit repeats that product's name. The train score may climb, yet the held-out cases gain nothing, because the edit captured what the cases were about rather than how the model failed. The better edit in eval hill-climbing describes the behavior behind the failures. Copying nouns or phrases from train cases is the quickest route to an overfit change.